Keeping the prompt cache valid while a Claude conversation changes direction means adding to the end of `messages` and leaving the top-level `system` and `tools` fields unedited. In the Messages API, the thing to add is a `role: "system"` message. When it carries a new instruction, the feature is called a mid-conversation system message, and it is stable. When it carries `tool_addition` or `tool_removal` blocks, it is a mid-conversation tool change, which is in beta and needs a beta header. On supported models, including `claude-haiku-5-5` and `claude-opus-5-5`, either kind preserves everything cached before it.